Priya runs product for a scheduling tool and wants one picture that shows her board how five rivals differ. Her first sketch plots them by headcount and age, and it says nothing about strategy.

The competitive-brief skill, part of the product-management plugin in Anthropic's knowledge-work-plugins repository, calls this picture a landscape map and suggests five common axes for it:

- Breadth vs depth (suite vs point solution)
- SMB vs enterprise (market segment focus)
- Self-serve vs sales-led (go-to-market approach)
- Simple vs powerful (product complexity)
- Horizontal vs vertical (general purpose vs industry-specific)

The skill's advice is to pick axes that reveal strategic positioning differences relevant to the market in question, because the right axes make competitive dynamics visible. If Priya's rivals split mainly between tools for any business and tools for dental clinics, horizontal vs vertical is a sensible axis for her map.